A translation bureau prices each subtitle job from a spreadsheet that multiplies the agent's expected steps by a cost per model request. The developer left approval settings blank and wants to know whether the spreadsheet misses anything.

It may. In Claude Managed Agents on Amazon Bedrock (beta), the agent toolset and MCP toolsets get the `auto` permission policy when none is set and `auto` is available. Under `auto`, a tool call can run, wait for approval or be denied, and Claude Managed Agents can send extra model requests to evaluate the call. The spreadsheet counts none of those.

AWS operates and bills the service, and the Charges section of AWS's guide to Claude Managed Agents says how these requests are charged. To confirm that `auto` applies, the developer reads each toolset's `default_config.permission_policy`.